**The `type` inside `stop_details.resumption`, tested before every resuming request (Python SDK)**

The `type` value of `stop_details.resumption` tells a Claude API client whether a paused turn can go on under Resumable Messages (beta, header `resumption-2026-10-08`). Resumable Messages let one assistant turn span several requests. Another request is justified only while the field exists and its type is `available`. At stops such as `end_turn` and `tool_use` the field is absent altogether, so code has to confirm that it is there before reading it.

```python
resumption = None
if details := response.stop_details:
    match details.type:
        case "max_tokens" | "server_timeout" | "pause_turn":
            resumption = details.resumption

resume_again = bool(resumption and resumption.type == "available")
```